**From subject to waterfall: the order of work in a claude-tag-oncall time chart**

In Anthropic's claude-tag-oncall plugin, `references/charts.md` defines a time chart for one subject that has an id and a timeline, for example a deploy, a job, a build, a stuck pipeline or a single slow request. The complete answer is a verdict followed by an overview, zooms and a final "where the time went" breakdown.

**Stage one: lanes.** A lane is one layer role of the subject. Listed outermost first, the roles are caller, scheduler or control plane, worker, child tasks, deliberate waits and retries, and external dependencies. Lanes are named in the subject's own vocabulary, and roles it lacks are dropped so that no empty lane is drawn. Each timeline is built from that layer's own primary source, and the sources used are stated. Adjacent lanes are cross-checked, since an outer interval must bracket the inner work it caused.

**Stage two: verdict.** It is given before any chart.

**Stage three: chart 1, the overview.** Each lane becomes one swimlane in the same order, on a shared absolute-time x-axis. An "as of" marker sits at the right edge, and a legend appears on the chart. The caption names the lanes and explains each colour.

**Stage four: charts 2..N, the zooms.** These cover at least the start-up and the single longest interval, number at most four, and otherwise run one per problem. A zoom is one PNG holding two panels on a shared x-axis: cropped lanes above, and below them a waterfall of the kind an APM trace viewer or browser network panel uses. Every step (request, query, queue wait, retry attempt) gets a row with its duration, sorted by start time and indented under the outer interval that brackets it.

**Stage five: the breakdown** closes the set.